**When "The import can’t start until a one-time download finishes" returns**

"The import can’t start until a one-time download finishes" becomes a matter for your administrator if it shows up again after you waited and retried a claude.ai import in Claude Desktop on third-party (3P). Ask the administrator to follow the "Workspace or Claude CLI fails to download" troubleshooting. Ask them as well to leave any earlier version of the Claude CLI binary, the helper program that runs imports and conversations, in place.